Predict the ID, build the rule, then verify against a real token. A Workload Identity Federation rule for the Claude API is first created with the SPIFFE ID the workload is expected to receive, and a JWT-SVID (identity token) is afterwards decoded where the workload runs, to see whether `sub` holds that ID. This is the procedure to follow when Idira Secure Workload Access assigns IDs from a custom SPIFFE ID template.